`outputSchema` is an optional declaration on a tool built with v2 of the MCP TypeScript SDK, and it places a requirement on results. Once a tool declares it, every successful result must include `structuredContent`, the result's structured data, that matches the schema. If it does not, the SDK replaces the result with an output validation error. For that reason the mcp-builder skill's Node/TypeScript MCP Server Implementation Guide (SDK v2) advises declaring `outputSchema` only on tools whose output is always JSON.